Waiting for an advisor model's guidance in a Claude Managed Agents (beta) session means waiting for one particular event. Normally the `anthropic.advisor` thread is created, starts running, delivers its advice, goes idle with `stop_reason: end_turn`, and terminates. That order is only typical: the advice may show up after `session.thread_status_idle` or even after `session.thread_status_terminated`. A handler that stops listening at either status can miss it. The only event that signals delivery to the primary thread is `agent.thread_message_received`.